**Does `attestation: null` mean nobody attested?**

*I'm building a list of unattested controls from the Compliance API's Security posture results. My rule: null `attestation` means no one signed off, and non-null means it's covered. Correct?*

Both halves are wrong. A control's `attestation` field is `null` while `status` is `descriptive`, `not_applicable` or `not_evaluated`, and in some other cases where the response doesn't show an attestation. A `null` therefore doesn't prove that nobody attested.

An object doesn't prove coverage either, since the response can show an attestation that is not in effect. A control can have `status` `not_attested` while its `attestation` object contains:

```json
"state": "review_due"
```

Read the attestation's `state` to see whether it is in effect, and the control's `status` and `rating` for the result.